**Q: I started from the authless Cloudflare template, and now I want users to sign in before they can call my MCP server. Is there something ready-made for OAuth?**

Cloudflare ships a package for it: `@cloudflare/workers-oauth-provider`. The `build-mcp-server` skill in Anthropic's mcp-server-dev plugin describes it as a drop-in that handles the authorization server side of OAuth, namely the endpoints for the CIMD and DCR auth flows, token issuance, and the consent UI. It wraps your `McpAgent`, Cloudflare's wrapper class for MCP servers on Workers, and gates the `/mcp` path behind a token check. To see the wiring, look at the Cloudflare template `cloudflare/ai/demos/remote-mcp-github-oauth`. The protocol details are covered in the skill's `auth.md` reference file.